A load balancer in front of several copies of Claude Code's self-hosted Agent Proxy needs a signal for removing one. That signal is a 503 from `GET /readyz` on the proxy's plain HTTP health listener, an endpoint that returns 200 after Anthropic has accepted a heartbeat. A lone copy is the exception: it goes on accepting connections until it shuts down, so it should stay in rotation. To learn only whether the process is running, call `GET /healthz`, which returns 200 for as long as it is.